AEFRM is the supplement brand in Anthropic's sample design spec for Claude Opus 4.8, a prompt for a desktop landing page. It sets the mood as a cold monochrome atmosphere, with pale silver-gray deepening into blue-gray and near-black, and applies that tonal system across the full page instead of bright accent colors. For layout it requests clear horizontal sections, a centered max-width container and generous margins. Type is a square, angular sans-serif with wider letter spacing than usual. The prompt ends by bounding the colors:

```text
Color palette should stay within this range:
#E9ECEC, #C9D2D4, #8C9A9E, #44545B, #11171B.
```